An analyst chatting with a data assistant built on the Claude API might ask for a column to be relabeled, then for an explanation of a puzzling trend. Only the second turn calls for more work from the model. The application can raise the level for that turn alone without breaking the prompt cache, since the cached prefix is kept. The feature for this is per-message effort, which varies effort between user turns and has its own restrictions.